**The Four MCP Tool Annotation Hints Compared**

Annotations are hints on an MCP tool that the host uses for UX, such as a red confirm button for a destructive tool or auto-approval for a read-only one. The tool-design reference in the `build-mcp-server` skill (plugin `mcp-server-dev`, repository anthropics/claude-plugins-official on GitHub) describes four.

| Set to `true` | What it declares | Host response |
|---|---|---|
| `readOnlyHint` | The tool has no side effects | May auto-approve |
| `destructiveHint` | The tool deletes or overwrites | Confirmation dialog |
| `idempotentHint` | The call is safe to retry | May retry on a transient error |
| `openWorldHint` | The tool talks to the external world (web, APIs) | May show a network indicator |

All of them default to unset, and the host then assumes the worst case. The reference advises marking every read tool `readOnlyHint: true`, alongside the read/write split advice in `build-mcpb/references/local-security.md`.

The two languages that the reference shows differ in placement. TypeScript uses an `annotations` field in `server.registerTool`:

```typescript
server.registerTool("delete_file", {
  description: "Delete a file",
  inputSchema: { path: z.string() },
  annotations: { destructiveHint: true, idempotentHint: false },
}, handler);
```

Python passes them to the decorator, as `@mcp.tool(annotations={"destructiveHint": True, "idempotentHint": False})`.

Servers submitted to the Anthropic Directory face a stricter rule. There, each tool must include `readOnlyHint`, `destructiveHint` and `title`, which determine auto-permissions in Claude, and this is a pass/fail criterion. Another criterion caps tool names at 64 characters. The complete set is published at https://claude.com/docs/connectors/building/review-criteria.